**Is setting up user profiles the same whether I reach Claude through AWS, Google Cloud, or Microsoft?**

No. When you use Claude through a cloud platform, user profile setup depends on which platform it is. A user profile represents an end customer, and its ID lets a request be attributed to that customer. The platform decides three things: which organization holds the profiles, what you link to that organization first, and where each request carries the ID.

Two AWS offerings show the difference. Amazon Bedrock needs each AWS account that sends IDs to be linked, and it expects the ID in the request body. Claude Platform on AWS needs no link if you create the profiles in your organization on that platform, and it reads the ID from the `anthropic-user-profile-id` header.